**`claude_plugin_archive_accessed`: the one recordable read**

`claude_plugin_archive_accessed` stands for a download of a plugin's files from a member's personal marketplace in Claude Enterprise. Among the read calls of the Admin API's Plugins API, it marks the only one that the Compliance API's Activity Feed can record; listing or retrieving plugins, versions and marketplaces isn't logged there. Reads through the Connectors API, which is in beta and unavailable with HIPAA readiness enabled, add no activity of any kind.